**Q: Having read plenty of post-earnings notes, I'd expect the DCF part of the earnings-reviewer plugin's report to put the old fair value beside the new one. Does it?**

Yes. Pages 8-10 of the earnings update report in the plugin's earnings-analysis skill (from Anthropic's financial-services repository) cover Valuation & Estimates, and they open with an Updated Valuation of 1-2 pages. Its discounted cash flow (DCF) update shows revenue growth and EBIT margin moving from old to new values. It also lists terminal growth and WACC, the weighted average cost of capital, both marked unchanged in the template. The updated fair value then appears next to the prior one:

```
Updated DCF inputs based on Q[X] results:
- Revenue growth FY24E: X.X% → X.X% (raised/lowered)
- EBIT margin FY24E: XX.X% → XX.X%
- Terminal growth: X.X% (unchanged)
- WACC: X.X% (unchanged)

Updated DCF fair value: $XXX (prior: $XXX)
```